Lena, a platform engineer at a game studio, wants to stop developers from using the Claude Code mode that bypasses permissions. Her dashboard script reads the organization's settings, finds a false value with a promising name, and marks the job as done.

That conclusion is wrong. In the Compliance API's effective organization settings (`GET /v1/compliance/organizations/{organization_id}/settings`), the boolean `claude_code_desktop_bypass_permissions_enabled` is a former admin setting for Claude Code's bypass permissions mode. False does not mean that the mode is blocked. The control that blocks it lives in Claude Code's managed settings: Lena sets `permissions.disableBypassPermissionsMode` to `disable` there. Her script should stop treating `claude_code_desktop_bypass_permissions_enabled` as evidence of a block, and she should confirm the managed settings value instead.